**One credential that header filtering does not remove**

Leaving `x-api-key` and `Authorization` out of a Claude API request capture does not clear it of secrets if the harness connects to an MCP server. That server's credential sits in the JSON body and goes out unchanged on replay, because the connector's tools are part of the preserved-thinking comparison on models like Claude Fable 5.2. The field is `authorization_token`. Fill it with a token scoped to testing while you capture, then rotate it.